**Q: I'm new to this. When a tool definition drops out of the model's context and the model needs it again later, does my host have to ask the MCP server for it a second time?**

It shouldn't have to. A Model Context Protocol (MCP) host that uses progressive discovery (loading tool definitions into context only when needed) should cache each definition once it has been fetched from a server. Memoize it host-side, and re-injecting it later won't need another `tools/list` round trip. Think of two separate stores: the host-side cache, and whatever is currently in the model's context. A definition can be absent from the context while it still sits in the host's cache, ready to be injected again.